**A coworker got a Claude Code message saying their session "isn't eligible" in auto mode. I'm on Max. Should I expect it too?**

No. Claude Code never shows that notice on a Pro, Max, Ultra, or Team plan. The full text your coworker saw is:

```text
We're changing auto mode to no longer charge for classifier requests in Claude Code. However, this session isn't eligible.
```

A classifier request is a safety check that auto mode makes on an action, such as a shell command, before it runs. The notice means the server's checks aren't reaching that session, so Claude Code is making its own classifier requests. On any of those four plans, including your Max plan, the message doesn't appear.